After each release of a fleet tracking tool, Marcus, an engineering manager, fills in a spreadsheet by hand: what review found, who fixed it, who signed off. It is usually a week out of date.

With Claude in the pull request (PR) review loop, the PR itself is the audit record. The review policy that the tech lead writes in `REVIEW.md` at the repo root is applied to all PRs. Findings, fixes, ratings and approvals are all logged in the PR history. When someone tags `@claude` on a comment through the claude-code-action, the thread shows both the request and the change.

Marcus can open the PR to reconstruct what happened. One condition governs the approvals he finds there: separation of duties holds only if branch protection requires a person's approval, since GitHub can count a bot's approving review toward a plain approval count.